**Connecting Claude Desktop to internal servers, docs, and dev tools**

An organization may want Claude Desktop to reach its internal MCP servers through a secure proxy, to access its internal documentation, or to connect to its development tools, all while its security architecture stays intact. A common way to do this is a local MCP server that runs on each user's machine via stdio, packaged with a `manifest.json` as a single-click install. That package is an MCP Bundle, known as MCPB (`.mcpb`).